Sofia is an engineer at a design agency that uses Claude Team. She administers the agency's developer account on Claude Platform and tried to collect the money the plan includes for building with Claude, but as a regular member of the Team plan she couldn't complete it.

Claiming the monthly API credits takes the right role in two places. On the Claude plan, the person must be a Primary Owner or Owner for Team, or the subscriber for Max or Ultra. In the Claude Console organization being linked, that same person must hold the Owner, Admin, or Billing role.

Sofia meets the Console requirement but not the Team one. The agency's founder, who is the Team plan's Primary Owner, can make the claim, provided he has the Owner, Admin, or Billing role in the Console organization that should receive the credits.